A deployment assistant offers its rollout tool only during a release window and withdraws it afterward. One rollout is still in progress when the window closes, and the developer worries that its outcome has nowhere to go.

Async tools on the Claude Messages API work with mid-conversation tool changes. A custom tool defined by a `tool_addition` block can have async calls, which are answered first with `status: "running"` and then with late results. After a `tool_removal` block withdraws the tool, the existing call still accepts late results, so the rollout's outcome can be sent as usual.

The wait tool, which Claude calls to pause until a result arrives, needs more care. In any request containing a running result or a late result, it has to be available after the last message. If the window's cleanup withdraws it too, the request returns a 400 error.